**Q: Self-hosted environment plus Managed Agents memory store: supported? How do the files get into my sandbox?**

It depends on the platform. On Claude Platform on AWS and on Claude Models on Google Cloud (Anthropic managed), sessions running on self-hosted environments cannot use memory stores.

Where the combination is available, the files arrive as a copy. A memory store (beta) is the collection of text documents that an agent keeps across sessions, and normally it is mounted as a directory in the sandbox. In a self-hosted sandbox that directory is not a live mount. Your environment worker downloads every attached store into the sandbox before the agent's tools run, then keeps the downloaded copy in sync with the store.